Oluwaseun cloned a colleague's Salesforce repository and opened it in Claude Code. He has the Salesforce Development plugin installed and wonders whether he must switch something on before asking for help.

He does not need to, provided that one file is there. The plugin's primary Salesforce development agent is named `salesforce-dev`, and it activates automatically in Salesforce projects, which it identifies by the presence of `sfdx-project.json`. Oluwaseun checks that the repository contains that file.

Once active, `salesforce-dev` routes requests in a fixed order according to the plugin's Claude marketplace listing. It goes through skills first, such as `platform-apex-generate` for Apex classes. Next comes the SF CLI, Salesforce's command-line tool. Direct API is the last resort. Oluwaseun can simply describe what he wants to build in natural language, and the agent routes the request.